**One profile, one organization**

The link between a user profile and a Claude organization is one-to-one within a single Linked billing app. A user profile is the developer's record for a customer, and Linked billing is the beta Claude API feature that bills requests to the customer's organization. A customer's organization can link to only one of the developer's profiles, and a profile can link to only one organization. Decide which profile stands for which organization before linking the first customer.